A corporate trainer has seen plenty of new software sit unused after launch. Asked to plan an introduction to an AI assistant, she wants to know what employees at another company did with one and whether they picked it up. Anthropic's Claude Enterprise case study on GitLab addresses both.

GitLab team members reported using Claude for Work across use cases that included writing, brainstorming, research and problem-solving, and these supported more specific workflows across the organization. On uptake, Taylor McCaslin, GitLab's product lead for AI and ML tech, said: "We are finding endless use cases for Claude. It's the most utilized new tool I've seen." The four activities were self-reported by team members, and the remark about utilization is McCaslin's own observation.